**Q: Renovate opens dependency update PRs in our repo and CI fails on a lot of them. What does it take to get Claude's PR Steward fixing those?**

PR Steward, the Claude Code feature that pushes commits to fix failing checks, needs four steps for a bot. The repository must be on github.com. Add branch rules and turn on PR Steward for the repository first.

1. List the bot in `.claude/skills/steward/SKILL.md` on the default branch.
2. At **Organization settings > Claude Ship**, set the repository's **Steward** option to **On** or **On (including drafts)**.
3. Check **Runs for**, and add the bot's login if it says **Listed users only**.
4. Test with an `@claude steward` comment on one of the bot's pull requests.

Steps 2 and 3 require the Owner role or the Claude Ship Admin permission.